`created_at` on a plugin helps you decide, in the Claude Platform Plugins API, whether your first Create a plugin attempt made it. After a resent create returns `409 plugin_name_taken` with a `details.plugin_id`, you get that plugin and confirm that it is yours and that `created_at` is not earlier than your first attempt. Do not treat the comparison as exact: allow for a difference between your clock and the server's clock.